**Recovering files that Claude Code failed to restore**

Version control is the fallback when Claude Code cannot put files back to their earlier state. Before restoring from it, make sure that each file that failed can be written to. This two-step recovery applies when Claude Code reports a count of failed files and blames a missing backup or an unwritable file, in the message `Couldn't restore N files: the backup is missing or the file can't be written`.